**Q: One Messages call, using an uploaded file plus an Agent Skill. How many beta headers is that?**

Zero for those two features on the Claude API, as of August 19, 2026. From that date, a Messages API request could reference a file uploaded through the Files API without `files-api-2025-04-14`, and it could load Agent Skills through the `container` parameter without `skills-2025-10-02`. The Skills API at `/v1/skills` left beta the same day and no longer required the Skills header either. Older code was safe on the Skills side, because requests that still sent `skills-2025-10-02` continued to work unchanged. The Files header needs more care, since `/v1/files` requests that still sent it received the previous response format.